A C# developer who wants to upload files to the Claude API without any beta header needs version 12.41.0 or later of the Anthropic C# SDK. From that version, the Files API, which has left beta, is reached through `client.Files`. If an older project attaches `files-api-2025-04-14` to its file requests, that value is the beta header of the Files API, and the project can be moved off it.